**Q: We deliver Claude Desktop on 3P settings from a bootstrap server. Can it also send the credential helper's arguments and its Windows path?**

Yes. A bootstrap server can deliver both `inferenceCredentialHelperArgs` and `inferenceCredentialHelperWindows`, under the same user-consent rule that applies to the helper path. The credential helper is the executable that prints the inference token.

The names differ in the nested response format, `bootstrap-config-v2`. There you set `args` and `commandWindows` next to `command` in `inference.credential`, as in this excerpt:

```json
{
  "inference": {
    "credential": {
      "command": "/opt/corp/bin/corp-cred-helper",
      "commandWindows": "C:\\Program Files\\Corp\\cred-helper.exe",
      "args": ["--environment", "production"]
    }
  }
}
```

`args` carries the helper's arguments, and `commandWindows` carries the path that Windows devices run.